**`<base-dir>/_sessions/`**

`<base-dir>/_sessions/` is where a Claude Code self-hosted runner (public beta, Team and Enterprise plans) creates entries for each cloud session. They include the Claude config directory with a local copy of the transcript, any uploaded files, and the session directory. By default the runner leaves them when the session ends. They accumulate on a disk that outlives the runner process, whether a persistent `--base-dir` or a restart on the same filesystem as in the Docker Compose recipe, so size the volume for that growth. Every session runs as the runner's own user, so later sessions on that disk can read them.